The operations staff at a furniture retailer complain that they click approval buttons all day in the Claude tab, while the developers using Code rarely do. Omar, their administrator, wants both groups to have the same option.

The key he needs in Claude Desktop on 3P (third-party) is `autoModeEnabled` ("Allow Auto mode"), a boolean available since version 1.10628.0. It offers Auto mode, where Claude decides which actions need approval. Unset, it offers the mode in Code only, and `true` adds the Claude tab:

```json
{ "autoModeEnabled": true }
```

Unless the key is `false`, new Code sessions normally start in Auto mode, which matches what the developers see. To check risky actions, Auto mode sends session details, such as folder paths and a user name, to the organization's provider. If the company routes inference through a gateway, that gateway must forward the check and its result.